Sensitivity label blocking, a beta feature for Claude Enterprise plans, stops the Microsoft 365 connector from acting on certain mail. Claude can't reply to, forward, move, change, send, or delete an email or draft whose Microsoft Purview label is blocked or can't be determined. For an action that covers a thread or several emails, a single blocked email causes the whole action to be refused.